**I expected a 400 when I sent thinking blocks from an unrelated account to Claude Fable 5.2, but the call went through. So they were accepted?**

Success doesn't mean the model saw them. Thinking blocks, which hold the model's reasoning, work only in the account that produced them or an account linked to it when they come from Claude Fable 5.2 or Claude Mythos 5.2. From any other account, the API removes the block before it reaches the model and lets the request succeed. To confirm, add the `thinking-binding-controls-2026-08-01` beta header on the Claude API or Claude Models on Google Cloud (Google managed). The response's `input_transformations` then lists every dropped block with `reason: "organization_binding_mismatch"`.